**Q: I assumed a self-hosted Claude Code runner tells Anthropic nothing about how its host is configured. Is that still so?**

That assumption doesn't hold for Claude Code 2.1.337. The release changed self-hosted runners to tell Anthropic's service about certain choices made on their host. A runner reports when its host does any of the following:

- asks for another model provider
- defaults to plan mode or to accept edits mode
- bans auto mode in managed settings

Plan, accept edits and auto are modes that a Claude Code session can run in. Those three cases are the ones the changelog lists for this change, and the recipient it names is Anthropic's service.